"My script can count words, but it can't tell me whether the answer actually helps," says Amara, who builds a tutoring tool with Claude on Amazon Bedrock. She wants to know if each reply covers everything the student asked and obeys the prompt's instructions.

A model grader fits these questions. In prompt evaluation, a model grader uses another AI model to assess quality: after the original output is produced, it makes an additional API request to evaluate that output. Claude Academy's Claude with Amazon Bedrock course notes that this gives tremendous flexibility for assessing response quality, quality of instruction following, completeness, helpfulness and safety.

For Amara, the tutoring reply comes from the first request. A second request then sends that reply to be evaluated against the qualities she cares about, here completeness, instruction following and helpfulness.